# Handoff memo: one message, three places it can appear

To whoever picks up our Enterprise Frontier Safeguards (EFS) storage work:

We recreated our Anthropic organization and are connecting a customer-owned Amazon S3 bucket in the AWS account that the old organization used. EFS is in beta. You may meet a failed check that begins "Another organization's External Storage", and the response depends on where it shows up.

**During Test setup.** Either another Anthropic organization has used part of this setup, or the bucket name is in use in some other AWS account. Our old organization may be the reason, since the check can count a deleted organization's storage destinations. We don't have to abandon the AWS account. Make sure that what we deployed is the dialog's file for this bucket, then retest. If the retest fails, pick a new bucket name and give it a key and roles of its own. A team whose AWS account no other organization has used would go straight to that step. Should the new bucket fail identically, tell our Anthropic account team.

**At workspace save, under Sealed Safety Data storage.** When it's the only failed check, we again need a new bucket name with its own key and roles.

**At workspace save, under Safety Case and Transcript storage.** When it's the only failed check, contact the account team. Do the same if the message says that the bucket can't store Cases and transcripts, or that storage can't be attached for transcripts yet. For other listed failures, provided that our roles don't have fixed names, fix them and save again.

Whenever the name changes, begin from **Connect storage**. **Finish setup** holds on to the AWS account and bucket name already entered.